The Amazon Bedrock console can generate both types of bearer token used with Claude in Amazon Bedrock, short-term and long-term. A bearer token, which AWS calls an Amazon Bedrock API key, replaces request signing. Short-term tokens have a second origin as well: AWS's token generator libraries. Instructions are in the Amazon Bedrock User Guide under API keys.